Marcus builds internal tools on a Windows laptop. He'd like Claude Code's shell commands confined so they can only write to certain folders and reach certain websites, and he wonders how to get that on his operating system.

The feature is Bash sandboxing in Claude Code, and on Windows the way to use it is to run Claude Code in WSL2. There, Marcus needs the same two programs that Linux users install, bubblewrap and socat, because the Linux sandbox uses them. If his WSL2 system is Debian or Ubuntu, this command installs both:

```bash
sudo apt-get install bubblewrap socat
```

He then restarts Claude Code. On Ubuntu, AppArmor can stop bubblewrap from starting, so that is worth checking if the sandbox doesn't come up.